**Q: I assumed agent skills and MCP servers were separate worlds. Can a skill have any say in which servers get connected?**

It can, when the Model Context Protocol (MCP) host uses dynamic server management, the pattern where servers are connected on demand instead of all at startup. Combined with agent skills, a skill file can declare which MCP servers it needs. The host then connects those servers only when that skill is invoked. A skill that works with CRM records could declare the Salesforce server, and the host would hold off connecting that server until the skill is used. The skill states the dependency, and the host is the one that makes the connection.